The `xhigh` and `max` effort levels on Claude Opus 5.6 come with two requirements when threshold compaction (beta) is enabled on the Claude Messages API. Set `max_tokens` to at least 64,000, and stream the response. Threshold compaction summarizes older context at a token threshold, and `max_tokens` caps that summary, so a low value can leave it cut off or missing without any error.